**Q: `foldSessionSummary` is a pure function, so updating summaries from `append` needs no locking. Correct?**

The fold is pure, but the steps around it are not safe on their own. In a Claude Agent SDK `SessionStore`, maintaining a session's summary inside `append` means reading the sidecar (the stored summary record), folding the new batch of transcript entries with `foldSessionSummary` (Python `fold_session_summary`), and writing the result back. Concurrent `append` calls for the same session can race on that sidecar. Serialize the whole read-fold-write sequence in one of three ways: wrap it in a transaction, write with a compare-and-swap, or hold a per-session lock. The protection belongs in your adapter's storage logic, around the call to the helper.